Several Sonnet versions are scattered across the services of a food-truck booking marketplace. A new matching step has to query availability for dozens of trucks and keep only those free on a given date. The lead developer needs to know which Sonnet versions can do that from one script.

The step calls for programmatic tool calling, where Claude's code invokes the availability tool inside a code execution container instead of returning to the model after each call. It runs in the Messages API with code execution tool version `code_execution_20260120` or later.

Four Sonnet models support it: Claude Sonnet 5.6, 5.5, 5 and 4.6. Claude Sonnet 4.6 is the sole 4.x Sonnet listed. Each of the four appears on the Claude API, Claude Platform on AWS, Claude Models on Google Cloud (Anthropic managed) and Microsoft Foundry (hosted on Anthropic).